A first-time founder preparing for a board meeting is asked to explain, in one slide, what automated assistants would actually fix at a company with too few people and too much work. He needs a short, clear list rather than a vague promise.

He can borrow the framework from Anthropic's November 3, 2025 article "Building AI agents for startups." AI agents, in that article's sense, are systems that manage business processes autonomously with human oversight. Anthropic says they directly address three resource constraints that every startup faces. First, they reclaim time spent on repetitive work. Second, they provide specialized expertise when those skill sets aren't available in-house. Third, they maintain quality while the company operates at startup speed. The article treats these three points as eliminating busywork, accessing expertise that's hard to hire, and the speed versus quality tradeoff.